A brand protection manager at a cosmetics company assumes that if nobody else has registered a name, it must be usable. Some names fail on their own terms, whatever is already on the register. The `/ip-legal:clearance` skill in the ip-legal plugin of Anthropic's claude-for-legal repository tests for this with a knockout check, run before any database search. It covers eight intrinsic problems that kill a mark regardless of prior registrations: generic; descriptive; deceptive or deceptively misdescriptive; primarily geographically descriptive or deceptive; primarily merely a surname; false connection; prohibited matter; and functional, which applies to design marks and trade dress. The skill tells Claude to assess each one plainly and flag problems. Passing them does not make the name clear: the skill never concludes a mark is clear, and a registered trademark attorney evaluates before anyone adopts, files or invests in it.